# Monitoring spec: tracking whether the advisor gets called

**Purpose.** Our agent uses the advisor tool (beta) on Claude Platform: an executor model runs the loop and may consult a stronger advisor model. This spec defines what to record and how to respond.

**Metrics, per task**
- Number of advisor consultations, rolled up into a consult rate
- Executor effort level
- System prompt version
- Score and cost

**Alert 1: consult rate near zero from the start.** Anthropic's Chartography run shows what this can look like. Claude Opus 5.5 at `low` effort called its Claude Fable 5.1 advisor on 1 of 300 tasks. Cost was about the same as running alone, and the score of 61.7 was 7 points under the executor alone.
*Response:* add a system prompt that asks for consultations, then take the measurement again. Do not close the alert on the prompt change alone. On 20 SWE-bench Pro problems, the prompt Anthropic suggests made no clear difference for Claude Sonnet 5.5.

**Alert 2: consult rate collapses after an effort reduction.** This pattern appeared on SWE-bench Pro with earlier models. One pairing consulted on most tasks at default effort, consulted on few once effort was lowered, and then scored below the executor alone at its default effort.
*Response:* put the executor's effort back where it was.

**Why effort and prompt version are logged.** The two alerts have different remedies, and those fields tell the on-call engineer which change came before the drop.

**Data to use.** Compute the rate on our own tasks. Published benchmark rates describe other workloads.